**Node project, TypeScript SDK. I was about to write a `while` loop that tracks pages of org members by hand. Is there something simpler?**

Skip the manual loop and use `for await`. In the Anthropic TypeScript SDK, organization members come from the Admin API call `client.beta.organization.users.list({ limit: 10 })`. Iterating that result with `for await` auto-pages, meaning the SDK requests each following page until all results have been delivered:

```typescript
for await (const user of client.beta.organization.users.list({ limit: 10 })) {
  console.log(user.id, user.role);
}
```

The options go in an object, `{ limit: 10 }`. The Admin API, which manages your organization and does not send messages, is available under `client.beta.organization` in SDK releases from August 26, 2026 on, so upgrade first if your version is older.